A live agent battle was billed as the final test in a series of hands-on sessions, after attendees shipped a first managed agent, gave it memory, wrote evals that move the score and composed multi-agent systems. Anthropic said it uses the same sessions to train its own technical staff and had adapted them for the audience. They formed the workshops at Code with Claude: Extended San Francisco, dated May 7, 2026.